**Claude Code's fast mode availability check and `ANTHROPIC_BASE_URL`**

The fast mode availability check is a request that Claude Code sends directly to `api.anthropic.com` before it offers fast mode, its faster and higher-priced configuration, on the Anthropic API. The request asks whether the organization has fast mode available, and it doesn't follow `ANTHROPIC_BASE_URL`. As a result, a network that sends Claude traffic through an LLM gateway and blocks direct egress to `api.anthropic.com` makes the check fail, although inference requests still work.